**Q: `drop_block_probe.py` called my run inconclusive and skipped a turn. Our traffic goes through an internal gateway, if that matters. What happened?**

One cause to check is a `thinking_mismatch_allowed` entry in the response's `input_transformations` array. The probe replays captured conversations against a preserved-thinking model such as Claude Fable 5.1, with the `thinking-binding-controls-2026-08-01` beta header, and it always sets `thinking.block_binding.prefix_mismatch_behavior`. The Claude API never returns `thinking_mismatch_allowed` to a request that sets that field. So if such an entry appears, the probe concludes that the field was stripped en route, treats the turn as not evaluated, and marks the run inconclusive. Check whether your gateway forwards this object intact:

```json
"thinking": {"type": "adaptive", "block_binding": {"prefix_mismatch_behavior": "drop_block"}}
```